# Test plan for a Claude Platform OAuth revocation wrapper

**Under test:** our helper that posts to `https://auth.claude.com/v1/oauth/revoke`. A *connection* is a customer's approval that lets our app bill their Claude organization. Claude Platform OAuth is in beta, so we rerun this plan when its behavior changes; it might not be suitable for production use.

**Input rule:** every request has client authentication in its body and exactly one target. The helper refuses calls with zero or two targets. It omits `token_type_hint`, which `auth.claude.com` accepts and ignores.

| Case | Target | Expected result |
| --- | --- | --- |
| 1 | `connection_id` (an `ocon_` ID) | That one connection ends |
| 2 | `user_profile_id` (a `uprof_` ID) | All our app's connections on that user profile end |
| 3 | `token`: access or refresh token of a `billing:attribution` connection | The connection and all its tokens end |
| 4 | `token`: access token under `org:billing_attribution` | Only that token ends |
| 5 | Case 1 repeated | HTTP 200, empty list |
| 6 | An unknown ID, or another app's | HTTP 200, empty list |

**Why case 4 differs:** `org:billing_attribution` is deprecated in favor of `billing:attribution`. Ending a connection approved under the old scope takes `connection_id` or `user_profile_id`, and its access token might keep working until it expires even after the connection ends.

**Assertions:** check the body, since status 200 alone proves nothing about connections. Case 1 should return:

```json
{
  "revoked_connection_ids": ["ocon_01HV9Z"]
}
```

Cases 4, 5, and 6 all yield an empty `revoked_connection_ids`. The response doesn't distinguish a token-only revocation from an already ended connection or an unknown or foreign ID, so the helper reports "no connection ended" without guessing a reason.